Two code samples were pasted into one file of a ski resort's trail-conditions bot: a basic Claude request and a beta one. Each built fine alone. Together they fail, with the C# compiler unable to decide which `MessageCreateParams` is meant.

This is CS0104, the ambiguous reference error. The file now imports both message namespaces of the Anthropic C# SDK:

```csharp
using Anthropic.Models.Messages;
using Anthropic.Models.Beta.Messages;   // unprefixed names now clash
```

As of Anthropic 13.1.0, the beta namespace leaves some names without a `Beta` prefix, among them `MessageCreateParams`, `Speed` and `ContentBlock`, and importing both namespaces makes the unprefixed names ambiguous. The safest fix is to keep just the beta import and call `client.Beta.Messages.*`:

```csharp
using Anthropic.Models.Beta.Messages;
```

If the file truly needs non-beta types as well, the non-beta namespace can be given an alias in place of a plain import.